**I'm writing a runbook entry for our on-call team about Claude prompt caching. What are the essentials?**

Three practices carry most of the weight.

First, re-verify cache health after every change. A check done once at setup doesn't cover later edits, and caching typically breaks silently.

Second, make sure the team knows what a healthy cache loop looks like in the usage fields of responses. At minimum, `cache_read_input_tokens` should be nonzero.

Third, when cache reads drop, hunt down the specific invalidator, the exact thing that broke the cache. Candidates include dynamic content in the cached prefix, a model change (the cache is per-model), and a mid-conversation change of the top-level effort on the Messages API, which can invalidate all or part of the cache.